If cache token counts remain at zero while you use Claude Code through Amazon Bedrock, your region is one possible cause. The Amazon Bedrock documentation lists the supported models, regions, and limits, and checking that list is the recommended next step. The feature involved is prompt caching, which Amazon Bedrock may not offer in all of its regions.